Plugin authors who want a Claude Code agent to work autonomously and produce high-quality results need to write its system prompt, the instructions that define the agent's role and procedure. Anthropic publishes guidance for that job in its `claude-plugins-official` repository on GitHub. Inside the plugin-dev toolkit, the agent-development skill keeps a `references` folder, and the guide there, headed "System Prompt Design Patterns", is the file `system-prompt-design.md`.